**Q: Functions from my PowerShell profile aren't found when Claude Code runs commands. Did I miss a setting?**

You've hit a known limitation. Claude Code's PowerShell tool, which lets Claude run PowerShell commands natively, is in preview, and during the preview it doesn't load PowerShell profiles. A function that exists only because your profile defines it won't be loaded from there when Claude runs a command through the tool.

The preview has one other known limitation: sandboxing is not supported on Windows. If you use the PowerShell tool on a Windows machine, don't count on its commands being sandboxed. The profile limitation isn't tied to a platform, while the sandboxing one is specific to Windows.